A cloud architect is collecting accounts of why software companies reach an AI model through a cloud provider, and wants a customer's own words. Tyler Davis, CEO of LaunchNotes, gave his reason in Anthropic's case study. LaunchNotes uses Claude in Amazon Bedrock for its core product management platform and for Graph, its developer productivity product. "What we value most about Bedrock is the straightforward access to the Anthropic foundational models while keeping our customers' data within our control," Davis said. He tied this to where the team puts its effort: "This means we can focus on building a great user experience while ensuring our data privacy and security are sound." The architect can record two points from Davis, simple access to the models and LaunchNotes' control over customer data.